**No client code for dispatching subagents**

A developer moving to multiple agents in Claude Managed Agents (beta) does not write a dispatcher or open a session per worker. The client makes a single session and follows a single stream. In this Python SDK call, `agent` is a coordinator created with a `multiagent` block, `env` is an existing environment, and the budget of `"2500"` cents equals $25.00:

```python
session = client.beta.sessions.create(
    agent=agent.id,
    environment_id=env.id,
    async_tools={"type": "enabled"},
    budget={"type": "limit", "max_list_cost": {"amount": "2500", "currency": "USD"}},
)
```

Choosing when to split the work is left to the coordinator, which automatically receives delegation tools as part of the multiagent session.